Warehouse staff ask an inventory agent to check stock across several systems. They want it to get going without deliberating first, yet still tell them what it is doing along the way. The agent runs on Claude Sonnet 5.5, where `thinking` type `"disabled"` returns a 400 error.

The Claude Messages API has a type for this case. `"between_tools"` switches off up-front thinking, and progress updates come back with text:

```json
{
  "thinking": {"type": "between_tools"},
  "output_config": {"effort": "medium"}
}
```

Three limits apply. Claude Sonnet 5.5 is the only model that accepts the value, and all others answer with a 400 error. Effort, which sets how much work goes into the whole response, has to be `low`, `medium`, or `high`; `xhigh` and `max` produce a 400 error. The type also takes no other fields, so adding `display` fails with a 400 error too.